**Q: New to Claude Managed Agents here. I'm turning on web access for our self-hosted agents, but I'd feel better if they had to get an OK before going online. Is there a feature for that?**

Yes, look at permission policies. In Claude Managed Agents, a permission policy can require approval before an agent searches the web or fetches a page, which are the jobs of the `web_search` and `web_fetch` tools. This is a different control from the domain settings on a self-hosted server. `web_tools.allowed_domains` and `web_tools.blocked_domains` limit which sites agents can read but don't limit search queries, whereas a permission policy can put an approval step ahead of the search or fetch itself.